**The `compliance_review_item` object**

`compliance_review_item` is the `type` of the object returned when you read a flagged message with the Safety Cases API, a beta part of Anthropic's Compliance API. Its other top-level fields are `item_id`, `organization_id`, `created_at`, `content_expires_at`, `workspace_id`, `actor`, `user_profile_id`, `read_reason`, and `details`. One example of `read_reason` is `{ "type": "safeguards_review" }`. For a message, `details` has `type` set to `message` and includes `message_id`, `model`, `content`, and `content_unavailable_reason`.